The grace period in Enterprise Frontier Safeguards (EFS, in beta) applies when a workspace uses customer-owned storage on Amazon S3 and Anthropic loses the ability to write to a bucket that holds Sealed Safety Data. It lasts up to 24 hours, and requests to the workspace keep working while it runs. Once it ends, Anthropic might refuse requests to that workspace. The figure is a ceiling, so the period can be shorter than a full day.